A JSON outputs schema (`output_config.format`, part of structured outputs on Claude Platform) constrains Claude's direct output and nothing else. Tool calls, tool results and thinking all fall outside it. As a result, a supported model such as `claude-opus-5-6` can think freely and still deliver structured output in its final response. Validation of tool names and inputs comes from a different feature, strict tool use (`strict: true`).